Diego writes Python all day, so when he labels the new autonomous helper in his Claude Code plugin, habit leads him to capitals and underscores. He stops to ask what the label is allowed to look like.

That label is the required `name` field in the agent file's YAML frontmatter. The agent-development skill in Anthropic's plugin-dev toolkit (repository anthropics/claude-plugins-official) describes it as the agent identifier used for namespacing and invocation, and sets three rules. The name must be 3-50 characters long. It may contain only lowercase letters, numbers and hyphens. It must start and end with an alphanumeric character, meaning a letter or a number.

Capitals and underscores both break the second rule, so Diego writes the words in lowercase and joins them with hyphens:

```yaml
name: test-generator
```